How many bytes one request may hold on the first-party Claude API depends on the endpoint. The Files API has the highest maximum at 500 MB, and the Batch API follows at 256 MB. Both Messages and Token Counting stop at 128 MB. An oversized request, such as a 200 MB call to the Messages API, is turned away by Cloudflare and never arrives at the API servers. The caller sees a 413 status with the type `request_too_large`.